`extraKnownMarketplaces` in Claude Code's `settings.json` can register several plugin marketplaces of different types at once. Here `acme-tools` is a GitHub marketplace and `security-plugins` comes from a self-hosted git URL. The word `source` appears twice per entry: the outer one is an object, and the inner one is a string naming the type.

```json
{
  "extraKnownMarketplaces": {
    "acme-tools": {
      "source": {
        "source": "github",
        "repo": "acme-corp/claude-plugins"
      }
    },
    "security-plugins": {
      "source": {
        "source": "git",
        "url": "https://git.example.com/security/plugins.git"
      }
    }
  }
}
```